The async tools feature, which lets an application on the Claude Messages API answer a slow tool call with `status: "running"` and send the outcome later, comes without a dedicated beta header. What it does require is in the request body: the wait tool declared in `tools`, a running `tool_result` for the slow call, and a further `tool_result` for the same call when the work is finished.